**We have `Chat.Read`, so why does searching my own 1:1 Teams chats through the local Microsoft 365 connector in Claude Desktop return an error with an admin consent link?**

Teams message search needs `ChannelMessage.Read.All`, even for 1:1 and group chats. Despite its name, this optional scope covers searching Teams messages, including those chats, as well as listing a channel's messages. It isn't in the standard read set, and it requires tenant-admin consent. Until it's granted, search returns the error that you saw.

`Chat.Read` still works without it: Claude can list your chats with `teams_list_chats` and read their messages with `read_resource`.

To enable search, have admin consent granted in Microsoft Entra first, then add the scope to the connector's `scope` field together with the standard scopes that you want to keep.